# Decision guide: sandboxing policy choices for Mac and Claude Desktop teams

These questions apply to administrators who require Claude Code's Bash sandboxing (operating-system limits on where Claude's shell commands write and which hosts they reach) through managed settings.

**Do developers use Claude's iOS Simulator tools?** Anthropic's example policy, which turns sandboxing on and keeps loosening settings off, can also disable those tools on Claude Desktop v5.1231.0 or later, depending on where the policy is deployed.

* If the tools are needed, set `allowMobileSimulatorToolsOutsideSandbox` to `true`. Builds and apps that Claude starts with the tools run outside the sandbox.
* If they are not needed, the policy requires no change.

**Is `sandbox.credentials.preset` enough to hide credential locations?** Setting it to `"standard"` locks the key against developer changes on Claude Code v2.1.341 or later.

* For Claude Desktop, do not rely on it alone, because some sessions ignore the key. Add managed `deny` entries for the locations to hide there.
* Developers can still open a location hidden by default, such as with a `filesystem.allowRead` entry.

**Do team programs write to the macOS Keychain?** Include them when testing the policy on one computer per platform, along with the other programs your teams use. If one fails, find the setting for its error in the Bash sandboxing troubleshooting guide and add that setting to managed settings.

**Is the sandbox blocking writes on the test Mac?** From a project folder other than your home folder, run `claude --permission-mode manual`, have Claude run `touch ~/sandbox-probe`, and approve it. macOS should answer `Operation not permitted`. The same probe on Linux and WSL2 should fail with `Read-only file system`.